**Q: My system prompt has a short instruction plus our long returns policy. Where does the cache setting go when I call Claude from Python?**

With the Claude Python SDK, write `system` as a list of text blocks and add `cache_control` to the last block you want cached. Here that block holds `POLICY`, the full returns policy:

```python
response = client.messages.create(
    model="claude-opus-5-5",
    max_tokens=4096,
    system=[
        {"type": "text", "text": "You answer questions about returns."},
        {
            "type": "text",
            "text": POLICY,
            "cache_control": {"type": "ephemeral"},
        },
    ],
    messages=[
        {"role": "user", "content": "Can I return opened headphones?"}
    ],
)
```

Prompt caching then covers both system blocks, because it runs from the start of the request through the marked block. The question differs on each call, so it belongs in `messages`, after the marker.